**We use custom roles on Enterprise. Which permissions does a scientist need to run Claude Science code on their own machine?**

That depends on how the code runs. For the member's own computer, turn on **Local code execution** for the role.

Running code directly on a Mac, Windows PC, or Linux computer, which gives files less protection, takes four permissions:

* **Local code execution**
* **Claude Code**
* **Claude Code cloud sessions**
* **Claude Code remote control**

These role permissions come on top of the organization-wide settings an Owner controls, such as **Members' computers** in **Organization settings > Claude Science**. Running directly isn't available to some organizations, including HIPAA organizations.